**Q: Short prompts, low request count, but Claude writes very long answers for us. Could the output alone trigger a rate limit?**

It could. The Claude API has three per-minute rate limits: requests per minute (RPM), input tokens per minute (ITPM) and output tokens per minute (OTPM). Exceeding any single one is enough to get an HTTP 429 `rate_limit_error`, even while the other two have room.

In your workload, long generated answers add up against OTPM, so that is the first limit to suspect. The response headers help confirm it: `anthropic-ratelimit-*-limit` reports your limits, `anthropic-ratelimit-*-remaining` reports the quota left, and `retry-after` gives the seconds to wait.